Consider a macOS 27 (beta) app whose developer would like to mark exactly where a long prompt is cached and to pick how long the cache lasts. With Claude reached through Apple's Foundation Models framework, both choices are out of the developer's hands. Nothing in the Foundation Models provider protocol represents a breakpoint position or a cache TTL. The beta Swift package Claude for Foundation Models therefore runs prompt caching automatically and leaves those two aspects fixed from the app's point of view.